**Q: How would I represent "this patient has confirmed, currently active diabetes" in FHIR JSON? I don't know which code systems to use.**

The sample R4 Condition in the `fhir-developer` skill of Anthropic's Claude for Healthcare plugin shows that case with three coded elements. `clinicalStatus` is `active` from `http://terminology.hl7.org/CodeSystem/condition-clinical`. `verificationStatus` is `confirmed` from `http://terminology.hl7.org/CodeSystem/condition-ver-status`. The diagnosis goes in `code` as SNOMED CT `73211009` (Diabetes mellitus), with the system `http://snomed.info/sct`.

```json
{
  "resourceType": "Condition",
  "clinicalStatus": {"coding": [{"system": "http://terminology.hl7.org/CodeSystem/condition-clinical", "code": "active"}]},
  "verificationStatus": {"coding": [{"system": "http://terminology.hl7.org/CodeSystem/condition-ver-status", "code": "confirmed"}]},
  "code": {"coding": [{"system": "http://snomed.info/sct", "code": "73211009", "display": "Diabetes mellitus"}]},
  "subject": {"reference": "Patient/123"},
  "onsetDateTime": "2020-03-15"
}
```